**Opus for the hard tickets, Sonnet for the easy ones: that's how our support bot routes. Which versions of each can auto-summarize long chats on Microsoft Foundry hosted on Anthropic?**

You have six Opus versions and four Sonnet versions to route between. The feature is threshold compaction, a beta Messages API capability that replaces older context with a summary once input tokens reach a trigger. On Microsoft Foundry (hosted on Anthropic), it supports Claude Opus 5.6, 5.5, 5, 4.8, 4.7 and 4.6, along with Claude Sonnet 5.6, 5.5, 5 and 4.6. Claude Models on Google Cloud (Google managed) supports exactly the same Opus and Sonnet versions for this feature.